**Clearing out an old Claude Desktop `.exe` install on Windows**

To stop users of Claude Desktop on third-party (3P) from opening the legacy `.exe` install, which has no virtual machine for tasks, remove it under each affected user's own account. The system account and elevated sessions are the wrong place for this job. With Claude Desktop closed, the user runs the uninstall command in a Command Prompt, waits for it to complete, and then deletes two leftovers: the shortcut `%APPDATA%\Microsoft\Windows\Start Menu\Programs\Claude.lnk` and the folder `%LOCALAPPDATA%\AnthropicClaude`. The uninstall command uses `Update.exe`:

```cmd
"%LOCALAPPDATA%\AnthropicClaude\Update.exe" --uninstall -s
```